**Design note: setting expectations for the minutes after a connect token is revoked**

This note is for teams that run an MCP tunnel in Claude Enterprise and want their status updates to match what the platform does. A connect token is the credential that a cluster or host uses to connect to the tunnel. Someone who copies one could take requests meant for your MCP servers.

*Decision 1: treat "revoked" and "disconnected" as two separate events.* Once an Owner (the Owner or Primary Owner role) selects **Revoke** on the tunnel's page, the token can no longer open a connection. Connections that it opened earlier stay up for a while longer.

*Decision 2: quote two deadlines.*

| Condition | Open connections of the revoked token end |
|---|---|
| Normal operation | Within about 5 minutes |
| Outage of Anthropic's token check | Within 1 hour |

A status update that promises only the shorter figure is wrong whenever the token check is down.

*Decision 3: warn users about failures.* For as long as those connections last, the token's holder can still take your requests, and such requests can fail. Separately, every cluster or host of yours that used the revoked token disconnects until it gets a new one.

*Decision 4: describe the exposure precisely.* Taking a request is different from reading it. A holder who has the connect token and nothing else can't read the requests. That limit covers the token alone, so if stored keys, a host or an Owner's account could also be exposed, check whether the procedure for a compromised MCP tunnel applies.

*Decision 5: don't pause the response.* After a successful revoke, the team goes on to check certificates and tokens and to deploy new connect tokens without waiting for the old connections to end.